**We just added `--use-anthropic-git-proxy` to our Claude Code runners. So I can drop github.com from the firewall now, right?**

Usually, with two exceptions. In a Claude Code self-hosted environment (public beta on Team and Enterprise plans), a runner with `--use-anthropic-git-proxy` routes its `github.com` git traffic through `api.anthropic.com`, so it doesn't need a direct path to `github.com`. Keep that path open if you set `--push-outcome-on-release` or if you push from a `post-session` hook.

The general rule, when there's no self-hosted Agent Proxy, is that runners need egress on port 443 or 22 to each git host their sessions use, for cloning and pushing. The flag's exemption covers `github.com` only, so another host, such as a GitHub Enterprise host, still has to be reachable.